A maintenance supervisor builds a Word manual by script, and wants a line near the top that jumps technicians straight to a procedure further down the same document. The `docx-js.md` tutorial in the resume-generator demo (anthropics/claude-agent-sdk-demos) handles this with two pieces of the `docx` JavaScript library: an `InternalHyperlink` that names an `anchor`, and a target Paragraph that carries a matching `bookmark`.

```javascript
new Paragraph({
  children: [new InternalHyperlink({
    children: [new TextRun({ text: "Go to Section", style: "Hyperlink" })],
    anchor: "section1"
  })]
}),
new Paragraph({
  children: [new TextRun("Section Content")],
  bookmark: { id: "section1", name: "section1" }
}),
```

The value `section1` appears as the link's `anchor` and as both the `id` and `name` of the bookmark. The supervisor places the bookmark on the procedure's paragraph and uses the same value in the link.